**We set some GitHub tools to `allow` in `toolPolicy` long ago, and Claude kept confirming merges anyway. Can I count on that?**

No. For third-party (3P) deployments, Claude Desktop v19.28495.1 (2026-12-15) changed the built-in GitHub connector so that Claude no longer asks before these tools when `toolPolicy` names them as `allow`:

- `merge_pull_request`
- `push_files`
- `create_or_update_file`
- `delete_file`
- `actions_run_trigger`
- `pull_request_review_write`
- `delete_repository`

To keep the question for any of them, set that tool to `ask` in `toolPolicy`, and do so before updating.